**`enrichment.py` in the `shopping_agent` package**

`enrichment.py` is a module of the shopping agent core in Anthropic's anthropics/commerce-agents repository. It covers two things: the built-in components joined to session records, and partial payloads while streaming. As part of `shopping-agent/core`, it is among the code that the shopping agent's three paths, on the Messages API, the Claude Agent SDK and Managed Agents, have in common.